**The `signature` of a thinking block**

The `signature` on a thinking block is where models with preserved thinking, such as Claude Opus 5.6 and Claude Haiku 5.5, record a fingerprint of the block's prefix. The prefix is everything before the block: `system`, `tools`, and earlier messages. The prefix check compares that record with what a later request sends. In the Claude API reference the check is named the conversation check, and its 400 error states that a failing block `is bound to a different conversation`.